**`stream.get_final_message()` and Resumable Messages**

`stream.get_final_message()` is the Python SDK call that returns a finished response object from a stream. For Resumable Messages, the Claude API beta that continues paused turns, SDK users read this final message instead of building a response out of stream events. Its fields are the same as those of a response without streaming, `stop_details` among them.

```python
with client.beta.messages.stream(
    model="claude-opus-5-6",
    max_tokens=32768,
    messages=[{"role": "user", "content": "Write a 20,000-word guide to SQL indexes."}],
    resumption={"type": "enabled"},
    betas=["resumption-2026-10-08"],
) as stream:
    response = stream.get_final_message()

print(response.stop_details)
```